**Q: Checking my reading of the anthropics/healthcare fraud-detection skill: when I load a payer's enrollment feed, `program` gets the same value on every row from that feed?**

Yes. In the skill's `enrollment` table, `program` is constant per payer feed and equals the payer's line of business. A Medicaid MCO (managed care organization) gets `medicaid`, and an MA (Medicare Advantage) plan gets `medicare`. A different value does show up in one case: known other coverage, ingested from the payer's COB/TPL (coordination of benefits / third-party liability) file, is added as extra `enrollment` rows carrying the other payer's `program`. Rows from the payer's own enrollment feed all carry its one line of business.